`developerModeEnabled` is a Claude Desktop device key, which is a setting that a device management tool installs on a computer and that applies whichever account signs in. Setting it to `false` makes the app's developer tools unavailable, along with the option to install an unpacked desktop extension. A desktop extension is a local MCP server that a member installs in Claude Desktop. Unpacked extensions that are already installed keep working after the key is set.